**The report builder on pilot cases**

The report builder in the build-eval workflow for Claude-powered apps turns a flow directory into `report.html`. For a grading pilot, a trial of the grader on a few cases, it needs the cases written into the flow's `baseline/` folder first:

```
.claude/hillclimb/<flow>/baseline/results.jsonl
.claude/hillclimb/<flow>/baseline/traces/<id>_rep0.json
```

Each case is a row in `results.jsonl` and has one trace file. The full eval runner writes the same shape. Once the files exist, the builder is run on the flow directory.